**When a chatbot's rules clutter its conversations**

Long, repetitive rule lists, internal directions visible to end users, requirements that shift from one question to the next, and a need to foresee every edge case all come from one design choice. They appear when a developer places a chatbot's rules, for instance "DO" and "DONT" lists about mentioning AWS services and avoiding competitors, in front of the question inside the user message. For Claude on Amazon Bedrock, the better place to shape behavior is the system prompt, where Claude is assigned a role to play.